Writing test cases for a Claude support chatbot requires a sense of how many kinds of interaction can occur. One conversation may have Claude answering questions, retrieving information and acting on a request, so list each of these jobs ahead of the build, perhaps drawing a flowchart of the points where the conversation can turn depending on user requests. The list also lets you prompt and evaluate Claude job by job. Anthropic calls this step breaking the interaction into unique tasks.